**How to Check Configuration and Routes Before Reusing Zoom's CRM-Sample**

These checks draw on `crm-sample-validation.md`, a reference file in the phone skill of the partner-built Zoom plugin for Claude (anthropics/knowledge-work-plugins on GitHub). That file reviews Zoom's CRM sample app, https://github.com/zoom/CRM-Sample, both for useful patterns and for drift issues such as internal contradictions and outdated shapes.

**1. Find the environment template by its real name.** The review found that the sample's README pointed to `.env.example`, but the file the repository actually supplied was `.env.sample`. A developer who follows the README's name literally would be looking for the wrong file.

**2. Account for all four environment keys.** The review observed these keys in the sample:

```
ZOOM_CLIENT_ID
ZOOM_CLIENT_SECRET
NEXTAUTH_URL
NEXTAUTH_SECRET
```

Two of the names begin with `ZOOM_` and two begin with `NEXTAUTH_`.

**3. Compare the middleware matcher with the route names.** According to the review, these were inconsistent in the sample: the singular `/call-log` appeared alongside the plural `/call-logs`. The two differ by a single trailing letter, so read them character by character.

**4. Confirm that every route the UI calls exists.** The review noted that a modal in the sample used the route `/api/calls/[id]`, and that this route was missing.

Steps 1, 3 and 4 describe the state of the sample as the plugin's review found it, so compare each one against the copy of the repository in front of you.